Teams that run an MCP server may want agents in Claude Managed Agents to obtain access tokens as themselves. The exchange works like this: Anthropic presents a short-lived JWT naming the agent and its organization to the team's OAuth token endpoint, the authorization server checks it, and an access token for the MCP server comes back. That JWT is called a workload authorization grant, a beta feature that Anthropic enables on request.